**A parser that crashes on ordinary replies**

Fatima is a student writing her first client for Claude. Her code branches on who wrote the returned message, then reads extra information about why generation ended. It crashes on replies where that information is empty.

Two fields of a beta Messages API (`POST /v1/messages`) response settle both problems. The `role` of the generated message is always `"assistant"`, so the branch is unnecessary. The `stop_details` field gives structured information about why model output stopped, and it is `null` whenever the `stop_reason` has no additional detail to report. A `null` there is a valid value that her code must accept.

In Python, with the response JSON parsed into a dict named `message`:

```python
details = message.get("stop_details")
if details is not None:
    print(details["type"])  # for example "refusal"
```